**Q: The reference agents in anthropics/commerce-agents can run on three different execution paths. I assume I have to reimplement the tool-call safety checks separately for each one?**

No. According to the commerce-trust-safety skill in the commerce-builder plugin, a rule enforced inside a tool call holds on all three paths, because the three share one executor. The executor's `_fenced`, for example, applies content fencing (sanitizing and labeling third-party text) to every handler, whichever path made the call. The guarantee is stated for rules inside a tool call. Post-turn memory extraction is described path by path instead: the Messages API runtimes run it, the SDK host calls the runtime, and the hosted path writes memory through `save_memory` only.